The `tunnel-setup` Secret, which holds a Claude Enterprise MCP tunnel's setup token, does not belong in the Argo CD Application's manifests. The stack's setup component runs before Argo CD applies those manifests. With the "Your own CA" option, where you create the certificate authority yourself, the `tunnel-ca` Secret also stays out of the manifests so that a prune can't remove it.